# Code review: team setup notes for Claude Code and the LLM gateway

The change under review adds onboarding notes that point Claude Code at the company's LLM gateway, the proxy it runs in front of the model provider. The team's background agents must always use the gateway.

```bash
export ANTHROPIC_BASE_URL=https://llm-gateway.example.com
export ANTHROPIC_AUTH_TOKEN=sk-gateway-key
```

**Comment 1: cover PowerShell and the other credential type.** These lines are right for Bash and Zsh once the gateway team's real values replace the placeholders. Please add the PowerShell form, and tell readers to substitute `ANTHROPIC_API_KEY` when their credential is an API key.

```powershell
$env:ANTHROPIC_BASE_URL = "https://llm-gateway.example.com"
$env:ANTHROPIC_AUTH_TOKEN = "sk-gateway-key"
```

**Comment 2: state the scope.** An export reaches one terminal session plus whatever is started from it. Someone who launches an editor from the dock or Start menu won't get the values. Adding the lines to `~/.zshrc`, `~/.bashrc`, or the PowerShell `$PROFILE` carries them into new terminals.

**Comment 3 (blocking): background agents.** A shell-only gateway doesn't reliably reach background agents, which Claude Code's supervisor hosts. Given our requirement, the values belong in the `env` block of a settings file such as `~/.claude/settings.json`. Keep the credential out of a project's `.claude/settings.json`, since that file is committed and shared.

```json
{
  "env": {
    "ANTHROPIC_BASE_URL": "https://llm-gateway.example.com",
    "ANTHROPIC_AUTH_TOKEN": "sk-gateway-key"
  }
}
```

**Comment 4: no speculative extras.** Some gateways also require a custom header, a credential helper, model discovery, a provider-format base URL, or turning off traffic outside the gateway path. Add those only if our administrator names them or our network restricts egress.